A quality tester at a small app company gets a report that a screen breaks on one phone but not on hers. There is a long list of devices and screen sizes to check, and nobody free to check them.

For the two-person team behind Juno, an AI health assistant for chronic illness, mobile testing is the hardest part. Juno connects Claude Code, Anthropic's agentic coding tool, through the Model Context Protocol (MCP) to mobile simulators that run in the cloud around the clock. When a bug appears, the process follows a set order. Claude Code reproduces the bug across devices and applies a fix. It then runs CI/CD checks, the automated checks in the build and release pipeline, along with a Claude Code review. Finally, it confirms the fix before it ships.